Text labels on the points of a sweep plot tend to collide, because in practice several cells (model, thinking and effort combinations) land on top of each other on at least one axis. The fix chosen by Anthropic's eval-audit-and-sweep skill is to avoid point labels and let the drawing carry the information. A larger marker means higher effort, across low, medium and high. A dashed line means thinking is on and a solid one means it is off. Each model family gets its own colour.